**The preserved-thinking enforcement probe**

The enforcement probe shows whether a request that fails the preserved-thinking check, which matches replayed `thinking` blocks to their conversation, gets an error. Send the model your code targets, for example Claude Sonnet 5.5, an edited history of its own with a thinking block after the edit. Include the `thinking-binding-controls-2026-08-01` beta header and omit `prefix_mismatch_behavior`. A 400 that the unedited request doesn't get means it got the error. `thinking_mismatch_allowed` entries mean it got none. An empty `input_transformations` array proves nothing. The Message Batches API returns 200 either way.